Failure notices from a film-festival scheduling tool are posted to the team's chat, and each one contains a full error body that nobody reads. The developer wants to trim error responses from the Claude API the way he already trims successful ones.

The `ant` CLI has a pair of flags for this. `--transform-error` and `--format-error` work like `--transform`, which picks out part of a response, and `--format`, which sets the output format, except that they apply to error responses:

```bash
ant beta:agents retrieve --agent-id "$AGENT_ID" \
  --transform-error error.message --raw-output
```

One exception affects his notices: if `--transform-error` matches nothing, the CLI prints the whole response body. A mistyped field path that matches nothing would therefore bring the long output back. Error output goes to stderr, so that is the stream his script forwards.